The allowance for a CA with no record, in a Claude Enterprise MCP tunnel leak check, lets an old or new certificate authority (CA) explain one certificate. Three conditions must all be true. A qualifying case applies, such as a failed or unfinished replacement, a lost CA or a return to the old CA. A running proxy might still serve that CA. And you have no record of its fingerprint. The Owner then revokes no certificate on the tunnel, contacts your Anthropic account team, and still checks the tokens.